Running the inventory system for a chain of bicycle shops, Marcus keeps leaving his editor to check on the Supabase backend behind it. He would prefer to say what he needs in plain sentences and have it handled from where he is already working.

The Supabase plugin for Claude Code is built for this. It connects Claude directly to a user's Supabase backend, for database management, project operations and development workflows. The plugin provides over 20 tools for managing Supabase infrastructure, and they are used through natural conversation. Once Marcus has connected his Supabase account, he can type a request such as "List all my Supabase projects" in ordinary English. The direct connection and the set of more than 20 tools are what let a conversational request reach his actual infrastructure.